**Q: I've just been asked to roll out Claude Code to my group on a Teams or Enterprise plan, and I've never done this. What are the steps?**

Setting up Claude Code with Claude for Teams or Claude for Enterprise takes three steps:

1. **Subscribe.** Subscribe to Claude for Teams yourself, since it's self-service, or contact sales for Claude for Enterprise.
2. **Invite team members.** Send the invitations from the admin dashboard.
3. **Install and log in.** Each team member installs Claude Code and logs in with their claude.ai account.

The first two steps belong to the organization, and the third belongs to each developer. Members run `claude` in a terminal after installing and sign in with the claude.ai account that the admin invited.